An office manager at a marketing agency often needs to look across whole sets of records, such as invoices, clients or payments. The agency uses FreshBooks, and she is checking which sets Claude can list.

Eight accounting list tools come with the FreshBooks connector for Claude:

```
accounting__list_clients
accounting__list_credits_for_client
accounting__list_estimates
accounting__list_expenses
accounting__list_invoices
accounting__list_item_and_services
accounting__list_payments
accounting__list_recurring_templates
```

Their names cover clients, credits for a client, estimates, expenses, invoices, items and services, payments and recurring templates. Invoices, clients and payments are all present, so her three main sets have matching tools. One spelling detail is easy to miss: the tool for items and services is `accounting__list_item_and_services`, with "item" in the singular.